For a well-scoped coding task, agent, or enterprise workload that needs both quick responses and strong intelligence, Claude Platform has a model that combines the two best: Claude Sonnet 5.6. Its ID is:

```text
claude-sonnet-5-6
```

A developer who reaches the model through a cloud platform should first check that platform's own model ID and setup before updating any code.